**Refreshing repository content in a Claude project**

After major changes land in a GitHub repository, or before you ask Claude for a new analysis of it, you'll want the Claude project that holds its files to have the latest version. Claude's GitHub integration provides a control for fetching those changes. Go to the project knowledge, find the repository you added earlier, and select **Sync now**.